**Decision guide: a new workspace or a new project for Claude Models on Google Cloud (Anthropic managed)?**

A second team wants to use Claude Models on Google Cloud (Anthropic managed), the Anthropic-run Claude API that is reached through a Google Cloud project. You can give the team another workspace in the existing project or a project of its own. The choice depends on whether the team needs separate resources or separate access.

**Add a workspace when the goal is to group resources.** Each workspace carries a distinct ID, and the ID set for a request decides which workspace owns the files, skills, batches, Claude Managed Agents sessions and similar resources involved. Your organization began with only the Default Workspace, and someone who can open the Claude Console creates more under **Settings > Workspaces**. An added workspace can later be renamed or archived on the same page, which the Default Workspace doesn't allow.

**Add a project when the goal is to keep people apart.** A workspace doesn't limit an IAM role, since roles are granted on the project and cover every workspace in it. Separate access means one Google Cloud project per team.

**Plan for the extra setup that a project needs.** Every project has its own Anthropic organization, so you run the setup steps again from step 2, which enables two services:

```bash
gcloud services enable claude.googleapis.com \
  anthropic-managed-claude.cloudpartnerservices.goog \
  --project=my-project-id
```

Before the team can make calls, the project needs an active subscription and an organization whose setup is complete. The calling identity needs `roles/claude.user` on that project plus Application Default Credentials. The team needs its project ID and workspace ID, and developers working locally need the gcloud CLI.